"has no extra usage available to pay for this review" is wording in the "⚠️ Code review skipped" comment that Claude posts on a pull request for Claude Code's Code Review feature. It has two possible causes: your organization's usage credits balance is empty, or the organization's overall monthly spend limit was reached. Ask an Owner to add usage credits or raise that limit.